The Chess Analysis plugin for Claude produces both an explanation and a printable page. According to its marketplace listing, Claude first has the Stockfish chess engine check every move of a finished game, then explains the blunders and the stronger moves. The user also receives a page to print, which contains boards and a chart.